# Who to contact during a restore, and what to ask

An administrator leads the database restore of a self-hosted Claude Managed Agents server, but several answers can sit with other people. Collect them at the right time.

**Whoever can revoke a credential at its issuing service, before the restore.** Ask whether any agent must be kept from a vault credential even for a few minutes. If so, have it revoked at the service that issued it. Keeping sandboxes stopped isn't sufficient, since unfinished turns can resume model and MCP calls the moment the servers start.

**Whoever manages the server's keys, before the servers start.** Three questions matter. Was the encryption key rotated since the backup? Then the server needs both keys. Was the server API key replaced? On Docker Compose, the new key goes into `CMA_SERVER__API_KEY` in the `.env` of the release being started, or the old key is accepted again. Were any keys revoked after the backup? Those revocations are redone once the servers run.

**Creators of scheduled deployments, at the end.** For each scheduled deployment that you paused, ask its creator to unpause it if it is still wanted.

**Teams that use the Files API, at the end.** Give them the list of files whose contents are gone, which this command produces when run as the documentation in the new archive shows:

```bash
cma-server files audit
```

**Application owners, before you drop anything.** What clients wrote after the backup remains in the database whose name ends in `_upgraded`. Ask whether they still need it, and drop that database once nobody does.